**The dataset generation prompt in "Building with the Claude API"**

The dataset generation prompt in Claude Academy's "Building with the Claude API" course asks Claude for test tasks. It states what the dataset will evaluate, shows example output in a JSON code block, restricts tasks to small ones, and requests 3 objects.

````python
prompt = """
Generate an evaluation dataset for a prompt evaluation. The dataset will be used to evaluate prompts that generate Python, JSON, or Regex specifically for AWS-related tasks. Generate an array of JSON objects, each representing task that requires Python, JSON, or a Regex to complete.

Example output:
```json
[
  {
    "task": "Description of task",
  },
  ...additional
]
```

* Focus on tasks that can be solved by writing a single Python function, a single JSON object, or a single regex
* Focus on tasks that do not require writing much code

Please generate 3 objects.
"""
````